When a developer asks an AI tool to refactor code, one test of the outcome is the ratio of syntactically correct code it produces. On that measure, a 59% increase in user-driven refactoring success was recorded for Claude over a popular frontier LLM, with neither model's version stated. The claim rests on internal benchmarks run by JetBrains, the maker of integrated development environments profiled in an Anthropic case study.